**What counts as a "local session" in Anthropic's Compliance API? I assume it means something run on a person's laptop rather than on a server.**

That is close. In Anthropic's Compliance API, a local session is a session that a user ran on their own computer in a Claude app while signed in with their organization account. Three conditions make up the definition: the session ran on the user's own machine, it ran in a Claude app, and the user was signed in with the organization account at the time.

Two response objects describe this kind of session, `LocalRetrieveResponse` and `LocalListResponse`. Both carry the same description, so "local session" means the same thing in each of them.